**Legacy models get marked down, right? I figured Claude Opus 4.8 would be the bargain Opus by now.**

It's the other way around for this pair. Claude Opus 4.8, the legacy model, has a base price of $5 per million input tokens and $25 per million output tokens. Claude Opus 5.6, the current Opus model and the suggested migration target, is priced at $4 for input and $20 for output.

Take a workload of 2 million input tokens and 1 million output tokens at base prices. On Claude Opus 4.8 that is $10 plus $25, or $35. The same token counts on Claude Opus 5.6 come to $8 plus $20, or $28. Per token, Claude Opus 5.6 is 20% cheaper in both directions.